If an hours figure were written while an RFQ was being taken in, the job would have two estimates, one of them unlabelled, and the quote would have to pick between them. To prevent that, machine hours, setup and cycle times, per-operation work content, comparables analysis and costing all belong to `quote-build`, after Gate 3 in the Claude for Manufacturing plugin's workflow. The intake stage cites only the work order, date and outcome supporting its score and ends with the registers, questions and bid/no-bid, which is the scope of the customer-inquiry-intake skill.